**I've set up plenty of Claude plugins, and I assumed A1 Lane is just an MCP server that I run myself. Is that right?**

No, on two counts. The A1 Lane MCP server (MCP is the Model Context Protocol, which connects an AI model to outside tools) is described in the plugin's Claude marketplace listing as hosted. The plugin is also more than the server. It bundles three things: the hosted A1 Lane MCP server, workflow skills and slash commands. Together they make up a plugin for drafting, scheduling and publishing social posts and videos, with a delivery receipt for every destination.